**Q: Can an admin decide which websites the browser inside Claude Desktop can visit? We run the third-party deployment.**

Yes. Claude Desktop on 3P (third-party deployments) has four managed-configuration keys for this in the Capabilities category. `builtinBrowserEnabled`, shown as "Allow the built-in browser", controls whether the browser is allowed at all. `builtinBrowserDefaultDomainPolicy` sets the default site policy in the built-in browser. For specific sites, `builtinBrowserAllowedDomains` holds the allowed ones and `builtinBrowserBlockedDomains` holds the blocked ones. These four keys also work with the Admin Console. Some other built-in browser keys, such as `builtinBrowserDataImportEnabled`, have no Admin Console badge, so don't assume the badge covers every browser setting.